Tumour and endosomal environments are acidic and binding can be pH-sensitive, which is why histidines in a designed binder are counted twice, once across the whole sequence and once at the interface with the target. Alongside those counts go the isoelectric point and the net charge at pH 7.4, obtained from biopython's ProtParam or from Henderson–Hasselbalch with standard pKa values. This procedure is specified in the developability reference of the Binder Gauntlet skill, published by Anthropic in anthropics/life-sciences.